Meetings open correctly in the property-viewing app that Priyanka is building for a real estate agency, but her screens do not react. Some notifications from the meeting never reach her code, and others arrive after they are useful.

In the Zoom Meeting SDK on iOS, these notifications are delegate callbacks, the calls the SDK makes to objects that the app has registered as delegates. The Zoom plugin's "iOS Common Issues" guide, in Anthropic's `knowledge-work-plugins` repository, gives two checks when callbacks are missing or late. One concerns order: register delegates before invoking join or start. The other concerns object lifetime: verify that lifecycle transitions do not deallocate coordinator or service objects.

Priyanka moves her delegate registration ahead of the join call. She then steps through the app's lifecycle transitions and confirms that her coordinator and service objects still exist after each one.